A concert ticketing app is quiet most days. When a big tour goes on sale, messages multiply overnight, many of them at three in the morning from fans in other time zones. The operations lead has been patching the gap with temporary hires and unpopular night shifts.

Both problems point toward a support chatbot built with Claude on Claude Platform. The first is a 24/7 availability requirement: Claude can provide support at all hours without fatigue, while staffing human agents for continuous coverage can be costly and challenging. The second is rapid scaling during peak periods: Claude can handle sudden increases in query volume with no additional staff to hire and train. The app's developer would begin by outlining an ideal ticket-buyer conversation, then break it into the individual tasks that Claude should carry out.